# Decision guide: resend, repair or escalate a failed Claude API call

Some Claude API errors need action before another attempt makes sense. Find the response you received and follow its row.

| Response | Meaning | Next move |
| --- | --- | --- |
| 402 `billing_error` | Billing or payment information has an issue | Check payment details |
| 409 `conflict_error` | The request conflicts with a resource's current state | Resolve the conflict, then retry |
| 413 `request_too_large` | The request is over its endpoint's byte maximum | Make it smaller |
| 429 from the tier spend cap | The usage tier's monthly cap was reached | Expect failures until access resumes |
| 500 `api_error` | Unexpected error inside Anthropic's systems | Consult `x-should-retry` |

**402.** Payment details are in the Claude Console. Customers of Claude Platform on AWS check AWS Marketplace instead.

**409.** Ask whether something else modified the resource at the same time, or whether a value that has to be unique is already in use.

**413.** The ceiling depends on the endpoint. On the first-party Claude API it is 128 MB for the Messages API and Token Counting API, 256 MB for the Batch API and 500 MB for the Files API.

**429.** A spend-cap response has no `retry-after` header, the header that tells a client how long to wait. Code should examine the error code to distinguish the cap from a rate limit, because a retry loop keeps failing against the cap.

**500.** If the `x-should-retry` header is `false`, don't retry. An error that persists goes to support, together with the request ID.